Claude's role in a Claude API bash tool integration is narrow: it determines which command to run and states it in a `tool_use` block. The tool, currently `bash_20250124`, is a client tool, so Claude never executes anything itself. Everything else is owned by the developer's application. That covers three things in particular: the shell process in which commands execute, the timeout applied to each command, and the safety checks performed on what Claude requests.